# Troubleshooting: common problems when building with AI, and where AI Fluency for Builders addresses them

Each entry pairs a symptom with the part of the Claude Academy course AI Fluency for Builders that deals with it.

**The AI's output ignores your constraints and context.**
The opening module, Introduction and AI Fluency framework, has you build a reusable brief that hands AI your values, constraints and context.

**You don't know where AI would help you most.**
That same module teaches you to tell the inner loop from the outer loop. It also has you map current work onto the 4Ds (Delegation, Description, Discernment and Diligence) so that your biggest opportunity becomes visible.

**You expected AI to handle a task reliably and it fell short.**
Go to the "How AI works" lesson. It shows how large language models like Claude are built and what developments made them possible, then covers where they predictably fall short. Knowing those limits helps you choose what to build with AI and what to expect from it.

**A vague user request produced the wrong result.**
Learn the Description Chain, the course's method for moving from a messy user need to an instruction precise enough for AI to act on.

**The code runs, yet the result disappoints.**
"It works" is too low a standard. The Discernment lessons give you five lenses for AI-generated work, code included: correctness, quality, fit, experience and responsibility.

**Your design feedback leads nowhere.**
The Discernment lessons also teach you to critique AI-generated designs and user experiences with feedback specific enough to be acted on.